A developer calls Claude with a key linked to her own user, and a backend job calls it with a key linked to a service account. In the beta Usage and Cost Analytics API, her requests are attributed to her and the job's requests to the service account, with each key's ID recorded in `api_key_id`. These are personal keys and service account keys. A legacy workspace key links to nobody, which makes the key the `actor` as well as the value of `api_key_id`.